**Users say Claude tells them it "doesn't know whether the tool ran" when they save a file through my connector. Is my server too slow?**

That message can come from a missed time limit. With the experimental MCP files extension (`io.modelcontextprotocol/files`), your MCP server has 60 seconds to respond to each call. An upload takes two calls, a first that asks Claude to send the file and a second that runs the tool, and the 60 seconds applies to each. Past that, Claude can tell the user that it doesn't know whether the tool ran.

In a Claude chat there is also an overall limit: both calls of an upload and all their files must finish in about 200 seconds. Otherwise the upload fails, or Claude can give the same message.